A school principal would like Claude to stay out of the staff social channel for good, and the district technician suggests switching it off there and then deleting the channel's entry altogether. That last step would undo the goal.

Removing a Slack channel from Claude Tag, through the beta `DELETE /v1/organizations/claude_tag/slack_channels/{id}` endpoint, is not a way to keep Claude out. Removal requires `enabled` to be set to `false` on the channel first, but the removal then deletes that `enabled: false` along with the channel's other stored settings. With nothing of its own left, the channel inherits its settings again, and the next time Claude is used in it, the channel can be set up anew under a new identifier. The technician should stop after setting `enabled` to `false`, since that stored value is exactly what a removal would erase.